Neither route works for detaching a whole Slack workspace from Claude Tag while manual changes are restricted. A person is refused in claude.ai, and a script has nothing to call, because the Claude Tag API (in beta, Claude Enterprise only) cannot disconnect a workspace. The way forward runs through an organization owner, who has to switch the restriction off before the disconnection can happen. That restriction is Claude Tag read-only mode.